A project or program tracker is one of the Claude Code team's living artifacts, the kind that stays useful as long as the work it supports. The team points to the tracker when discussing where things stand, refers to action items by number, and links back to it in every weekly recap. According to Kevin Martin's December 16, 2026 article, routines (tasks Claude runs on a schedule) in Claude Tag keep it up to date, and each change is logged, giving a history of how things shift over time.